**How Slack's engineers fix bugs with an Anthropic tool**

Fixing bugs and helping teams move faster are the two uses that a Slack engineer reported for Anthropic's agentic coding tool. The account comes from Anthropic's Slack case study, where Staff Site Reliability Engineer Robert Ansel described what his team does with it. The tool he named is Claude Code.